**Is there a setup guide for the Claude for Small Business plugin? What will I have when I finish it?**

The guide is a Claude Academy resource titled "How to install and use the Claude for Small Business plugin". It covers four things: installing the plugin, seeing what's in it, customizing it for your business, and running your first task. When you reach the end, the plugin is tailored to your business and that first task is already done. Look for it under "Start here" in the Claude Academy collection "Claude for small business".